Latest version or fixed version is a choice made each time a session is created in the Claude Managed Agents beta. Passing only the agent's ID string selects the latest. Passing an object with `type`, `id` and `version` selects exactly that version, as below. Either value goes in `agent`, one of the two required CreateSession fields, the other being `environment_id`.

```json
{
  "agent": { "type": "agent", "id": "agent_def456", "version": 4 },
  "environment_id": "env_abc123"
}
```